"Do I have to switch the whole sandbox off just to test in a browser?" asks Wen, a QA engineer whose team checks a booking site in Chromium and uses Claude Code on Linux.

She does not. Tools like Chromium need to create user namespaces in order to run, and Claude Code has a setting that lets sandboxed commands on Linux create them. It is called `sandbox.allowNestedUserNamespaces`. Wen opens Claude Code's `settings.json` and sets it to `true`. According to Anthropic's Claude Code changelog, this means developers who test in a browser can keep the sandbox on.

Keeping the sandbox on this way comes with a condition that Anthropic spells out. Code from a sandboxed command can end up running outside the sandbox while the setting is enabled, so Wen should not count on any of the sandbox's restrictions, and should turn the setting on only where she needs it.